# Design note: when Claude asks, skips, or warns in Claude for Government

Two December 2026 releases changed the moments at which Claude Desktop involves a member in the middle of work.

**Repeated approvals.** The Microsoft 365 connector asks for approval before Claude takes an action. Release 2026.12.16.1 added the choice **Allow for this task** to those approvals in Chat and Cowork when Auto mode is not in use, on Claude Desktop 19.28495.0 or later. The grant has two bounds: it covers the same kind of action, and it lasts for the rest of the task. A member who is cleaning up files can approve deletion once and let Claude delete further files without another prompt. Some actions stay outside the grant. Claude asks each time before sending an email, sending a Teams message, changing a calendar event, or changing an automatic reply.

**Shell commands.** The same release made Chat and Cowork run a safety check on shell commands even when Auto mode is off, also from Claude Desktop 19.28495.0. The result of a flag is that Claude skips the command. A member who notices that a command was not run can consider this check as a possible reason, even outside Auto mode.

**Usage limits.** Members have a 5-hour and a 7-day usage limit. Release 2026.12.22.1 added warnings that appear as a member nears either one. They cover Code as well as Chat and Cowork, and they need a later app than the two changes above: Claude Desktop 19.56994.0 or later.